The `journal-entry-prep` skill in Anthropic's finance plugin says to recognize revenue based on performance obligations and delivery, and shows three typical revenue entries:

- Recognize previously deferred revenue: debit deferred revenue, credit revenue.
- Recognize revenue with a new receivable: debit accounts receivable, credit revenue.
- Defer revenue received in advance: debit cash or accounts receivable, credit deferred revenue.